**Which transparency log responses can my client store, and for how long? I assumed all tiles were static files.**

That holds only for full ones. In the Compliance API transparency log (beta, part of Access Transparency), tiles hold Merkle hashes and entry bundles hold the leaf bytes of events. A full tile or a full entry bundle never changes, so it arrives with:

```text
Cache-Control: private, max-age=604800, immutable
```

All remaining responses are marked as not storable. This group includes partial tiles, checkpoints, proofs, keys and errors:

```text
Cache-Control: private, no-store
```

Your client can keep full tiles and full bundles for the `max-age` of 604800 seconds, and it should request the rest fresh. Both headers include `private`, which limits caching to the requesting client and rules out a shared cache.